Finding no instructions for your deployment tool at some step of a Claude Enterprise MCP tunnel leak response doesn't leave you stuck. If the tunnel was installed through Argo CD, or with `kubectl apply` (a category that covers Kustomize), there is a default for any step that lacks tool-specific directions: use the Helm instructions. This fallback applies only where the tool has nothing of its own.